After a long feedback conversation, lab manager Ingrid is about to tell Claude to rewrite her experiments file. She hesitates, because she isn't sure which of the many suggestions would end up in it.

AI Fluency for Scientists (beta), a Claude Academy course, splits this into two steps in lesson 15. First she asks to see the proposed changes so that she can decide whether she agrees:

```
Let's actually change these experiments based on the most useful insights from this conversation. Recommend specific changes to the experiments based on that approach. Show me a table: the old experiment, the new experiment, and why you would change it.
```

Only once she agrees with the table does she send the second message:

```
I agree with your changes. Go ahead and update the file.
```